**The feature eligibility table and the three arrangements behind it**

The feature eligibility table lists which Claude API features each of Anthropic's data handling arrangements covers. There are three such arrangements: legacy zero data retention (Legacy ZDR), HIPAA readiness, and Enterprise Frontier Safeguards (EFS ZDR). The last of these is in beta. Standard retention outside all three is described separately, in Anthropic's commercial data retention policy and its consumer data retention policy.